**Q: My Zoom Video SDK for Web listeners are scattered all over my code. Is there a suggested way to register them in one place?**

The event-handling guide in the Zoom plugin for Claude shows a `ZoomEventHandler` class for this. Its constructor takes `client` and `stream`. Calling `init()` runs eight setup methods, which register the connection, participant, video, audio, share, chat, recording and device handlers. Each handler is a method of the class and is bound with `.bind(this)` when it is registered through the class's own `on` helper:

```javascript
init() {
  this.setupConnectionEvents();
  this.setupParticipantEvents();
  this.setupVideoEvents();
  this.setupAudioEvents();
  this.setupShareEvents();
  this.setupChatEvents();
  this.setupRecordingEvents();
  this.setupDeviceEvents();
}

setupConnectionEvents() {
  this.on('connection-change', this.handleConnectionChange.bind(this));
}
```

To use it, create the object and initialize it:

```javascript
const eventHandler = new ZoomEventHandler(client, stream);
eventHandler.init();
```